Effective, efficient, ethical and safe are the four qualities that Claude Academy attaches to good interaction with AI systems. Ethics and safety stand in that list next to effectiveness and efficiency. Helping a person reach interactions of this kind is the aim of what the lesson "Why do we need AI Fluency?" calls AI Fluency.